**What "Apply these changes" approves in tres-invoice-bill-matching**

In the `tres-invoice-bill-matching` skill of the TRES Finance plugin for Claude Code, Claude asks "Apply these changes to **{orgName}**? (yes/no)" and proceeds only on yes. That yes approves the match between the transaction and the ERP invoice or bill, and nothing else. Fiat alignment, which changes the transaction's fiat value, needs its own explicit yes, and so does syncing to the ERP. This holds even if the opening request said "sync to QBO" (QuickBooks Online), because that request was made before the user saw the actual match details.